`TypedDict` and Pydantic are the two foundations of the type system in the Anthropic Python SDK. On the request side, nested parameters are defined as `TypedDict`s from Python's `typing` module. On the response side, the objects that come back from the Claude API are Pydantic models. Because both directions carry types, your editor can offer auto-complete and show documentation as you write a call. VS Code users can go a step further and set `python.analysis.typeCheckingMode` to `basic`, which surfaces type errors so that bugs are caught earlier.